**Q: I just installed the Firebase plugin in Claude Code. I assume I now have to learn a special command syntax before Claude Code can use any Firebase tools?**

That isn't required. The plugin's listing in the Claude plugin marketplace says that once it is installed, Claude Code gains access to Firebase tools automatically, and you can drive them with natural-language prompts. These are the examples it suggests trying:

- "Query all users from my Firestore collection"
- "Show me the latest Cloud Functions logs"
- "Send a test notification via Cloud Messaging"
- "Get the Crashlytics issues from the last 24 hours"
- "Deploy my Firebase hosting configuration"

Built-in prompts such as `firebase:deploy` are also available as another option.